**Why claude.ai connectors disappear after `managed-mcp.json` is deployed**

Once an organization deploys `managed-mcp.json`, that file controls MCP servers in Claude Code exclusively by default, and the claude.ai connectors that Claude Code fetches itself no longer load. A user has no way to turn them back on. The organization can have them load next to the deployed file by changing one managed-only Boolean from its default of `false`. In `managed-settings.json`, that means setting `"allowAllClaudeAiMcps": true`.